# Code Review: Hand-Written GitHub Tools for a Claude Chat App

**Change under review.** The author is adding GitHub support to a chat interface so users can ask Claude things like "What open pull requests are there across all my repositories?" The change proposes a schema and a function on our server for each of these tools:

```
get_repos()      create_repos()
search_issues()  create_issue()
update_issue()   create_file()
```

**Comment 1: scope.** These six tools touch only part of GitHub, which spans repositories, pull requests, issues, projects, and much more. Covering it this way commits us to writing, testing, and maintaining a schema and a function for an enormous number of tools.

**Comment 2: suggested alternative.** Model Context Protocol (MCP) addresses this workload. An MCP Server wraps an outside service and holds ready-made tools for it. Our server would become an MCP Client connected to a GitHub MCP Server, whose tools, each a schema plus a function, make the calls to GitHub. We would not write the GitHub integration tools ourselves.

**Comment 3: what moves.** Two burdens leave our server under MCP. The tool definitions shift to the MCP Server, and so does tool execution.

**Author's reply.** "We already use tool use with Claude. Isn't an MCP Server the same thing?"

**Reviewer's response.** Many people assume so, but the two are separate ideas that work together. Tool use describes how Claude actually calls a tool. An MCP Server is what supplies the pre-built schemas and functions being called. Adopting MCP keeps tool use in the app and changes who implements the tools.

**Verdict.** Changes requested: replace the six hand-written tools with a connection to a GitHub MCP Server.